**Code review: a toolset change meant to guard against huge MCP results**

*Context.* A pull request changes an agent in Claude Managed Agents (beta). The author worried that `list_issues`, a tool on the GitHub Model Context Protocol (MCP) server, might return too much text, and disabled it:

```json
{
  "type": "mcp_toolset",
  "mcp_server_name": "github",
  "configs": [{ "name": "list_issues", "enabled": false }]
}
```

**Comment 1: the size worry is already handled.** Once an MCP tool's output passes 100,000 characters (about 25,000 tokens), the platform writes it to a sandbox file without any configuration. The model is given a shortened preview plus the path, and can open the file for the full text. If size is the only reason for this entry, remove it.

**Comment 2: the rollout plan misreads session creation.** The description says a successfully created session proves the server works. It does not. Creation checks declared hosts against the environment's networking, but it leaves connectivity and credentials unvalidated. A session starts and stays interactive even when the server is unreachable or refuses the credential.

**Comment 3: handle `session.error` instead.** That event names the failing server in `mcp_server_name` and includes a `retry_status`. Branch on the error type. `mcp_authentication_failed_error` points to a rejected vault credential, a required credential with no match configured, or a failed OAuth token refresh. `mcp_connection_failed_error` points to an unreachable server or an organization that has turned off the MCP connector.